**My check `message.stop_reason == "refusal"` is never true in Ruby, even on Claude API requests that were clearly refused. What's wrong, and where is the reason reported?**

You're comparing against a String, but in the Anthropic Ruby SDK the value is the Symbol `:refusal`. Fix the comparison, and you can also read the reason: when `stop_reason` is `:refusal`, the response includes a structured `stop_details` object with a `category` field and an `explanation` field. The standard pattern tests both the stop reason and the presence of `stop_details` before reading them:

```ruby
if message.stop_reason == :refusal && message.stop_details
  puts "Category: #{message.stop_details.category}"
  puts "Explanation: #{message.stop_details.explanation}"
end
```